An energy company exposes its maintenance scheduler to claude.ai through a Claude Enterprise MCP tunnel. Its login service, the OAuth authorization server, lives inside the company network. The engineer suspects that the usual way of adding the scheduler won't suit this arrangement.

When the authorization server is internal, or when its source-IP allowlist blocks Anthropic, the engineer identifies the case before an Owner adds a custom connector:

- If the tunnel has no route for the authorization server, the procedure for setting up OAuth sign-in replaces the standard connector steps.
- If a route exists but there is no split metadata, setting the Tunnel OAuth configuration replaces them.

The standard steps leave **Tunnel OAuth configuration** off. They still apply in a third case, a route plus split metadata, provided that `authorization_servers` in the MCP server's `/.well-known/oauth-protected-resource` lists the route's hostname.